`ownedSession` is the check that session-touching routes pass through in the Chat SDK × Claude Managed Agents quickstart. When it rejects a session, `/api/history` returns 404 even though the session is visible in the Console. Rejection happens if the session belongs to a different agent than `CLAUDE_AGENT_ID` or is archived. A related message, "This session has ended on the server", appears when the session behind a conversation was archived, deleted or terminated, or when `.env` now points at a different agent. The remedy there is a new chat; the old transcript remains in the Console.